Parents comparing daycare centers in a childcare search app can tap to see a summary of each enrollment contract, written by Claude. Support tickets show two complaints: words like "indemnify" mean nothing to them, and every center's summary is laid out differently.

Both complaints match success criteria, the standards used to assess legal summarization with Claude. Readability calls for text that is clear and easy to understand, and when the audience is not legal experts, the summary should leave out legal jargon that could confuse them. Consistency applies when multiple documents are summarized: each summary should keep the same structure and approach.

The developer states in the prompt that the readers are parents with no legal training and supplies one fixed outline: fees, hours, sick days, withdrawal. Reviewers then check samples for confusing terms and for departures from the outline.